When startup triggers external links in a Zoom virtual-agent web integration, fragile `defer` script behavior is something to avoid. Flows built on `target="_blank"` or on `window.open` are better given explicit handling. Both recommendations belong to the Zoom plugin for Claude, which is partner-built and hosted in Anthropic's knowledge-work-plugins GitHub repository. The web troubleshooting guide in its virtual-agent skill states them under the heading "Third-Party Link Behavior."